**I'm comparing Claude Enterprise groups with our identity provider and only want the synced ones. Is there a flag for that in the Compliance API?**

Check `source_type` on each record from List Compliance Groups or Get Compliance Group. The value `scim` marks a group synced from an external identity provider through SCIM (System for Cross-domain Identity Management). The value `direct` marks a group that someone created manually through claude.ai. For your comparison, keep the `scim` records. A synced group looks like this:

```json
{
  "id": "rbac_group_01P9qRsTuVwXyZa2BcDeFgHjK",
  "name": "Engineering",
  "description": "Engineering team members",
  "source_type": "scim",
  "roles": ["rbac_role_01N2pQrS8tUvWxYz5AbCdEfGh"],
  "created_at": "2025-06-01T10:00:00Z",
  "updated_at": "2025-06-15T14:30:00Z"
}
```

Notice that the ID starts with `rbac_group_` even though this group came from SCIM, so read `source_type` for the origin. Both group endpoints require a Compliance Access Key with `read:compliance_org_data`.